Tool calls in a streamed Claude response can arrive before a refusal does. A safety classifier may stop the response after the call has already streamed, and the stop reason comes only at the end of the stream. An app should therefore wait for the stop reason before it runs a tool that changes anything. In the Messages API, the stopped case reports `stop_reason` `"refusal"`.